**A turn's result and the session cost in the Claude Desktop on 3P status line**

A turn's result closes the turn in Claude Desktop on third-party (3P), and the app doesn't add the turn to the session cost until that result arrives. The result can come seconds after Claude's answer ends, for example when a Stop hook runs first. The status line program, which prints your organization's text above the message box, can then run twice for the turn. The `cost` field in the first run's input may not include the turn yet.